Commit access to a repository is a way to give instructions to an agent in self-hosted Claude Managed Agents, because committers can write skills into `.claude/skills`. A repository's skills are always readable by the agent. You can stop your server from directing agents to them by setting `git.repository_skills` to `false`, yet that doesn't hide the files. Review the list of people who can commit before you attach the repository to a session.